A student running a Slack helper for his university robotics club asks what his server should send back for notifications it has no use for, and whether returning an error for them is harmless. It isn't. The `skill.md` guide for the Slack × Claude Managed Agents bridge in Anthropic's claude-quickstarts repository says a webhook handler should return 2xx once it has either handled the event or ignored it.

Any other response makes Anthropic retry the delivery, and about 20 consecutive Anthropic failures auto-disable the endpoint. This matters because a workspace webhook fires for every session in that Anthropic workspace, including ones the bot never started. For those, the bridge checks for its `slack_channel` metadata key and returns 204 when it is absent. Ignored events therefore get a success code, just like handled ones.